The log parser behind a publishing house's alerting tool crashes a few times a day with missing-field errors. It reads an email address and an IP address from every Claude organization event, assuming a person is always behind the action.

Activities in the Compliance API Activity Feed come from several kinds of actor, and `actor.type` is the discriminator, the field that says which kind. The parser should branch on it before touching other actor fields.

When `actor.type` is `user_actor`, `actor.user_id` and `actor.email_address` are present. The network fields follow a different rule: `actor.ip_address` and `actor.user_agent` are absent on some actor types, `anthropic_actor` and `scim_directory_sync_actor` among them.

The repaired parser reads user ID and email in its `user_actor` branch, and treats IP address and user agent as optional. Those two types are examples, so the optional handling should not be limited to them.